**Q: In one or two paragraphs, what problem do async tools in Claude Managed Agents actually fix? The name alone doesn't tell me much.**

A: They fix the blocked agent. With an ordinary tool call, the agent is held up until the result comes back. If that call takes several minutes, the agent can't reply to you or make progress on anything else for the whole time.

Async tools, a beta feature on select models, move the waiting elsewhere. The agent writes a short script that calls the tool, and the script is what sits and waits for the result. The agent is then free to carry on with other work and to respond to messages that your application sends. When the tool finishes, its result goes to the script, and the agent reads what the script outputs.